**Skipping the zip step: how do I keep folder paths when uploading a manifest and a `SKILL.md` from Python?**

Wrap each file in a `(filename, file)` tuple whose first item is the path within the plugin. The Python SDK sends a bare file object under its base name only, which loses the folder.

```python
client = anthropic.Anthropic()

with (
    open(".claude-plugin/plugin.json", "rb") as manifest,
    open("skills/account-research/SKILL.md", "rb") as skill_md,
):
    plugin = client.organization.plugins.create(
        files=[
            (".claude-plugin/plugin.json", manifest),
            ("skills/account-research/SKILL.md", skill_md),
        ],
        marketplace_id="marketplace_01Lp8uM5qS1yG6tV3aW4kQ7r",
    )
```

This creates the plugin through the Plugins API (Claude Enterprise organizations only). The `marketplace_id` argument is optional and names an organization-owned `manual` marketplace. Without the tuple, the manifest arrives as `plugin.json` and is not found.